To catch mistakes that a single skill's instructions miss, each Claude for Legal plugin keeps a set of guardrails shared across its skills. Among them are premise verification, a destination check, a cross-skill severity floor, a pre-flight citation banner and source-tag discipline, plus two rules known by their wording: "verify user-stated legal facts" and "Scaffolding, not blinders." In the anthropics/claude-for-legal repository, these guardrails live in `<plugin>/CLAUDE.md`.